**Networking modes and the reach of an agent in Claude Managed Agents**

Claude Managed Agents (beta, header `managed-agents-2026-04-01`) runs each session in a sandbox whose configuration comes from an environment. A cloud environment's `networking` setting decides which hosts code in that sandbox can contact. In `unrestricted` mode, the sandbox can send requests to every host on the internet apart from those on a general safety blocklist. That blocklist should not be confused with an allowlist. It removes certain hosts, but it places no limit on which remaining sites the agent visits or on what the agent does once it gets there.

The access covers writing as well as reading. The agent's `bash` tool is able to send any kind of request, so the agent can post data, fill in and submit forms, call APIs, and execute scripts that alter data held by external sites. On some sites, a request that merely fetches a URL is enough to change data. Because the agent acts on behalf of the developer who runs it, its actions may break a site's terms of service or leave new accounts and records on that site.

By default, none of this waits for a person. A permission policy determines whether a tool call needs approval, and the default policy for the agent toolset is `always_allow`. Under it, `bash` commands execute with no approval step, including the ones that make outbound requests.

Data moves in both directions as well. Files, tool outputs, and any credentials or secrets placed in the sandbox can be sent out of it. Coming in, webpages, API responses and other content that the agent reads may carry instructions that redirect its next steps, which is known as prompt injection.